Copying a request body from another project, a developer of a voice-ordering kiosk for a pizza chain notices a field that names backup handling and hopes it will keep orders flowing. The kiosk reaches Claude through Amazon Bedrock's `bedrock-runtime` endpoint.

That field is the `fallbacks` parameter, which drives server-side fallback, where the platform handles the fallback for the caller. Server-side fallback is not supported on `bedrock-runtime`, so the parameter should be removed from the kiosk's requests.

The replacement is the client-side fallback pattern, in which the fallback logic lives in the application's own code instead of in a request parameter. For this kiosk, the backend that sends the Messages API request also takes responsibility for making the fallback request.